**Q: Missed estimated-tax quarter: what steps does Anthropic's small-business plugin have Claude follow?**

The plugin's tax-season-organizer skill lays out three parts for the case where a due date has passed with nothing paid against it.

1. Name what was missed, giving the amount and the date.
2. Show the catch-up amount separately from the going-forward amount, so the late payment and the next scheduled payment each get their own line.
3. Send the penalty question to the accountant, flagging that a penalty applies without estimating how much it is.

These steps come from the skill's calculation-assumptions reference, which also tells Claude not to merge the missed quarter silently into the quarters that remain.